Diego's tidy-up script loops over every project space his ad agency has ever created and pulls an old reporting bot out of each one. It runs fine until it reaches last year's closed campaigns, where it stops with HTTP 400.

Those workspaces are archived, which explains the failure. The Claude API's Delete Service Account Workspace Member endpoint, `DELETE /v1/organizations/workspaces/{workspace_id}/service_accounts/{service_account_id}`, returns 400 when the target workspace is archived.

An already removed membership is not the cause, because removal is idempotent and returns 200 in that case. Diego can leave archived workspaces out of his loop, or have the script expect a 400 for them and move on to the next one. Every call in the loop needs an OAuth access token with the `org:admin` scope, as Admin API keys are not accepted.